The value of `streamingTransporter` is a streaming-capable PSR-18 HTTP client object that the Anthropic PHP SDK uses for streamed Claude API responses. In the example below, Guzzle's client class is imported under the alias `GuzzleClient` and constructed with `['stream' => true]`. The object is then wrapped in `RequestOptions::with(...)` and handed to the SDK's `Client` constructor as `requestOptions:`.

```php
use Anthropic\RequestOptions;
use GuzzleHttp\Client as GuzzleClient;

$myStreamingClient = new GuzzleClient(['stream' => true]);
$client = new Client(
    requestOptions: RequestOptions::with(streamingTransporter: $myStreamingClient),
);
```